# `enforceAvailableModels` in Claude Code

`enforceAvailableModels` is a managed setting that arrived in Claude Code 2.1.175 (June 12, 2026). It tightened `availableModels`, the allowlist of models that may be used. With the setting enabled, the allowlist also constrained the Default model: if Default would have resolved to a model outside the list, Claude Code fell back to the first allowed model. Enabling it also stopped user settings and project settings from widening a managed `availableModels` list.